**Compaction latency results in the Claude Cookbook**

The Claude Cookbook's latency optimization demo, published November 2, 2026, ran ten insurance claims through one Claude API conversation in three modes. Threshold compaction at 50K tokens, where the request crossing the limit writes the summary first, left one turn waiting 21.4 seconds. Background compaction, where a separate on-demand request wrote the summary, had a longest wait of 4.9 seconds. With no compaction the longest wait was 5.4 seconds. Both compaction modes are beta features, and latency changes with service conditions, so these timings may not replicate.